A junior programmer has the shared-browsing library loading on a product configurator page but cannot see where to get an object to start sessions or react to what happens in them. The quick start in the Zoom plugin's Form Completion Assistant guide, in Anthropic's knowledge-work-plugins repository, shows the step she is missing. It calls `ZoomCobrowseSDK.init` with the settings object and a callback that receives `success`, `session` and `error`. When `success` is true, the code saves `session` in a variable named `sessionRef`, so the help and end buttons can use it later, and registers event handlers with `session.on(...)`.

```javascript
let sessionRef = null;

ZoomCobrowseSDK.init(settings, function({ success, session, error }) {
  if (success) {
    sessionRef = session;

    session.on("agent_joined", () => {
      showBanner("Support agent is now helping you");
    });
  }
});
```

Here `settings` holds the Zoom Cobrowse SDK's annotation and masking options.